Marisol sells hand-poured candles from an online shop she built on Wix. Visitors arrive every day, yet orders have stayed flat, and she cannot tell what is putting people off. She wants a second look at the shop that starts from nothing more than its web address.

A plugin listed in the Claude marketplace (claude.com/marketplace/plugins) is built for that starting point. It is called "WiX Stores Sales & CRO - Automations.app", and its listing describes the job in one line: "Audit a Wix Stores URL to find what's costing your store sales." CRO stands for conversion rate optimization. The listing page has an "Add to Claude" link. After adding the plugin, Marisol would supply her Wix Stores URL as the thing to be audited.